Setup, the component of the Claude Enterprise MCP tunnel stack that stores the stack's certificates in a Kubernetes Secret, is tied to full syncs when Argo CD manages the deployment. Argo CD runs it at each full sync of the Application, including every one after the first. Two conditions stop it from running. One is using your own server certificate. The other is this chart value:

```yaml
setup:
  skip: true
```